For a public library's recommendation kiosk, a Java developer wants Claude Opus 5.6 to return novel titles as an object his code can loop over. He has hit a compatibility problem: the SDK's own schema check blocks a schema before it is sent.

Structured outputs fit the goal, since they return JSON that follows a schema, and the Claude Java SDK derives that schema from a class. Passing `JsonSchemaLocalValidation.NO` to `outputConfig` skips the local check:

```java
import com.anthropic.core.JsonSchemaLocalValidation;
// ...

static class BookList {
    public List<String> books;
}

void main() {
    StructuredMessageCreateParams<BookList> createParams = MessageCreateParams.builder()
        .model(Model.CLAUDE_OPUS_5_6)
        .maxTokens(2048)
        .outputConfig(BookList.class, JsonSchemaLocalValidation.NO)
        .addUserMessage("List some famous late twentieth century novels.")
        .build();
}
```

The chain starts at `MessageCreateParams.builder()` and yields `StructuredMessageCreateParams<BookList>`. `BookList` is `static` because the Jackson library behind deserialization can't instantiate non-static inner classes. The Claude API still validates the schema on receipt.